Starting a session in Claude Managed Agents involves deciding how closely it should follow the stored agent. To track whatever version is newest at creation time, pass the agent's ID as a string. For a fixed, known version, pass an object with `"type": "agent"`, an `id` and a `version`. If this one session needs different settings, such as another model, use an object whose type is `"agent_with_overrides"`. All three choices go in the same place, the `agent` parameter of the session create request.